Preparing for a client meeting, researching a billing question, and scanning the book for opportunities are three jobs done by advisors and operations teams. A plugin in the Claude marketplace says it was built for those teams and those jobs. That plugin is Black Diamond, and it gives Claude a connection to the user's Black Diamond data for plain-language answers.